# Quick setup and full setup in ip-legal, compared

The cold-start-interview skill of the `ip-legal` plugin (GitHub repository `anthropics/claude-for-legal`) offers two ways to configure an intellectual property practice profile. Claude is told to put the choice to the user before asking anything else, inside a short preamble of 3-4 lines that the skill calls "fork-first".

| | Quick | Full |
|---|---|---|
| Stated time | 2 minutes | 15 minutes |
| Basics | Role, practice setting, jurisdiction, IP areas worked in | The same basics, with the items below added |
| Enforcement posture | Working default | Real posture: aggressive, measured or conservative, with actual triggers |
| Approvals | Default approval thresholds | Approval matrix for each letter type |
| Brand watch | Working default | Brand watch list and watch service |
| Other additions | None | OSS acceptable-use policy, outside-counsel roster, portfolio register |

The IP areas a user can name are trademark, patent, copyright, trade secret and OSS (open source software).

On the quick path, Claude asks only two parts of the interview: Part 0, which covers role, practice setting and integrations, and Part 1, which covers the practice-area mix. Everything else is written to the config with a `[DEFAULT]` marker. In its closing message Claude explains that when a skill's output feels off, the cause is usually a default that needs tuning, and that the skill will say which one.

A quick start is not permanent, and two commands lead to the longer interview. The preamble gives this upgrade, available at any time:

```
/cold-start-interview --full
```

The quick path's closing message gives this command for doing the whole interview:

```
/ip-legal:cold-start-interview --redo
```